A machine learning engineer finishes each experiment in a notebook and then faces the dull part: rewriting the working code as a pipeline. She wants to know whether anyone has handed that step to an AI tool and how much time it saved.

Anton Biryukov, a Staff Software Engineer quoted on Anthropic's Claude Code product page, described doing so. He said Claude Code "has dramatically accelerated our team's coding efficiency." His process has two stages. First he writes EDA (exploratory data analysis) code in a notebook, "pulling data, training a model, and evaluating it with basic metrics." Then he asks Claude to convert that code into a Metaflow pipeline. By his account, "This process saves 1-2 days of routine (and often boring!) work per model." The figure is Biryukov's own report about his workflow.